Linked billing, the Claude Platform OAuth feature that lets your customers pay for Claude usage in your product through their own Claude organization, is in beta on every model. On the Claude API, the Messages API supports it with Beta status for all models. The beta header `user-profiles-billing-2026-10-01` is required only on requests that send `billing_policy`.